**Q: Which assumptions should a Claude API latency optimization report record? A checklist would help.**

The "what was assumed" section of the report covers these items:

- the scope of the work
- which wait is being measured, and at which percentile
- the quality bar
- the cost limit
- the platform
- where and when the baseline was measured
- which documentation pages were opened, and when

The place and time of the baseline are worth care, since Claude API latency varies with traffic load and time of day. In the report's order, this section comes after today's speed and the results, and before the account of where the time goes.